Locating a master services agreement (MSA) with a sample company and summarizing its key terms, checking which non-disclosure agreement (NDA) requests still await legal review, and opening a new NDA request are three things a user might ask Claude to do. These are the sample requests that Chamelio, a platform for in-house legal teams, suggests for its connector on the Claude marketplace.